Partway through a session, a database-tuning assistant adds a `role: "system"` message that tells Claude to write PostgreSQL syntax only and sets a per-message effort level for the harder queries. Later the app summarizes the session, and neither setting is in force afterward.

The cause is how on-demand compaction (beta, header `compact-2026-09-04`) treats the range it summarizes. System messages in that range are summarized with everything else. Once the `compaction` block stands in for them, their text instructions stop applying, and the effort level they set is not carried over.

Turns after the block run at the request's top-level `output_config.effort`. If the request sets none, they run at the model's default, and this continues until a later message sets a level. The assistant gets both settings back by stating them again in a `role: "system"` message sent right after its next new `user` turn.